**No swapping commands during a permission check**

Getting the permission rules to approve one command and then executing a different one is not possible for a Claude Code hook at the check stage. The fields `tool`, `input` and `tool_use_id` are fixed for the whole evaluation. A plugin that needs to change a call does so earlier, at `tool.call`, so the rules see the call as rewritten. The event that pins these three fields is `tool.check`, where the sec-default mod holds deny rules.